**Q: How do I keep provider versions from drifting between my laptop and CI with the Claude apps gateway AWS Terraform module?**

A: The module's README in anthropics/claude-code recommends locking providers once in your copy, for five platforms:

```bash
terraform providers lock -platform=linux_amd64 -platform=linux_arm64 \
  -platform=darwin_amd64 -platform=darwin_arm64 -platform=windows_amd64
```

Then commit `.terraform.lock.hcl` and drop its line from `.gitignore`.

The reason is that `versions.tf` pins providers by range only. Without a committed lock file, the registry serves the newest build within that range. A lock covering all of these platforms gives hash continuity across machines and CI, and it turns provider upgrades into diffs you can review.